**Q: I'm making a little shopping helper, and I'd love for it to just recommend things rather than say "according to the search results" all the time. Did the Claude Pinecone example handle that?**

Yes, with one instruction. The answer prompt in the Claude Cookbook's Python tutorial on retrieval-augmented generation (RAG) with Pinecone, from February 18, 2024 and written for claude-2.1, closes with this sentence:

```
Do not reference the search results in your answer.
```

The tutorial's sample answer from claude-2.1 follows it. Asked what gifts would get a daughter more interested in science, the model recommends an age-appropriate science kit, such as a beginner chemistry set, magnet set or crystal growing kit for a younger child, and never mentions the retrieved product descriptions.